**Q: New to these workshops. After Claude opens my StockPilot pull request, is anything left to do, and does anyone look at what I wrote?**

One step remains, and it is Claude's. The submit-solution skill, the instruction file in the GitHub repository anthropics/cwc-workshops that guides StockPilot workshop submissions, ends with a fifth step called "Confirm". In it, Claude is told to give you the URL of the pull request and to thank you. Claude is also told to mention that "facilitators read every PR and the feedback directly shapes the next run of this workshop." So according to the skill, the answers in your PR description about the hardest part and the one thing you would change are read by the workshop's facilitators.